**Our company runs on AWS. Did Anthropic's AWS announcement offer only one new way to build with Claude there?**

No, it named two. Anthropic's announcement "New ways to build with Claude on AWS" covers Claude Managed Agents for Amazon Bedrock and Claude via AWS AI Factories. Anthropic says these two offerings give customers more choice in two respects: how they build agents, and where they deploy Claude. The announcement appears among the enterprise announcements on the Claude Resources page at claude.com/resources, under that title.